Twenty minutes ago, Tomasz, who builds tools for a museum's education team, started a job to reorganize the memory behind their tour-planning agent. Now he has three questions: is it finished, where did the result go, and how many tokens has it used?

All three answers come from one endpoint in the Claude API's beta Dreams feature. A dream is an asynchronous job that turns past sessions into a reorganized version of a memory store, and it can be fetched by its ID:

```
GET /v1/dreams/{dream_id}
```

Tomasz puts the ID of his dream in place of `{dream_id}`. The dream that comes back lets him check its status, its output memory store, and its token usage. Creating a dream returns the dream to poll, and this is the call for checking it again.